A legal operations manager is planning next quarter's contract review process and wants to know whether she can count on a Thomson Reuters integration with Claude staying the same throughout. The terms of the CoCounsel Legal connector give no such assurance. The listing in the Claude marketplace states: "The connector is offered as a pilot and may be modified, suspended, or withdrawn at any time, in whole or in part, without notice."

Three outcomes are therefore possible for the pilot: modification, suspension, or withdrawal. Each may affect the whole connector or only part of it, may happen at any time, and may come without notice. For the manager's plan, this means that the CoCounsel Legal connector may work differently, or be unavailable, on a day when her team expects to use it.